`labels` is the array inside a Compliance API `purview_sensitivity_labels` value of type "found". When it is empty, every place where that file type can store a Microsoft Purview label was read, and the file has none apart from labels marked disabled or removed. When it has entries, they are in no particular order, number at most 16, and never repeat the same `label_id` and `entra_tenant_id` pair. More labels may exist if part of the file could not be read, the file names more than 16, or an ID in it is not a GUID.